**tres-data-collection-commit and its proposed companion guard**

The tres-data-collection-commit skill of the TRES Finance plugin pairs its not-yet-implemented wait-for-completion enhancement with a second idea, which it calls "the other half of that story." That idea is a companion guard placed inside `tres-asset-balance-validation`, the skill that cross-checks collected balances against DeBank. The guard would refuse to run, or would issue a warning, while a Commit (the on-chain data-collection job) is still in progress.